**Which browsing data reaches the Claude API**

A file downloaded or uploaded during a browsing task, like the browser session itself, remains in the environment the developer runs. What the application hands back to Claude is different: returned tab state, page text, and screenshots count as API request content. An organization with a zero data retention (ZDR) arrangement has that content handled under it, and otherwise the standard retention policy governs. This describes the browser use tool, `browser_toolset_20260801`, which is eligible for ZDR, subject to restrictions on Anthropic's Covered Models.